**Q: Minimum payload for creating a federation issuer in the Claude API?**

Two strings: `issuer_url` and `name`. For the beta endpoint `POST /v1/organizations/federation_issuers`, which registers an OIDC issuer that your organization trusts for workload identity federation, `issuer_url` is the `iss` claim value to match against and needs at least 1 character. The `name` is the issuer's slug identifier.

```json
{
  "issuer_url": "https://token.actions.githubusercontent.com",
  "name": "github-actions"
}
```

The remaining body parameters, `check_jti`, `jwks` and `max_jwt_lifetime_seconds`, are optional, and so are the `anthropic-version` and `anthropic-beta` headers. The call must be authenticated with an OAuth access token that has the `org:admin` scope; an Admin API key is not accepted.